**Which model is using the tokens?**

An engineering manager, Oleg, set up an agent that uses Opus for the main agent and Haiku for subagents, the helper agents it delegates to. He sees one combined cost per run and can't tell whether the planner or the helpers account for most of it.

The Claude Agent SDK answers this on the result message. It includes `modelUsage` in TypeScript, or `ResultMessage.model_usage` in Python, a map from model name to that model's token counts and cost. Reading it shows where the tokens are going, model by model.

The map suits Oleg's setup because it counts subagent requests alongside the top-level loop, whereas the result's `usage` field leaves subagents out. It is a running total like `total_cost_usd`, so the values shouldn't be summed across one call's results. The cost figures are client-side estimates, useful for development insight and approximate budgeting but not authoritative billing data.